**Specification: a linter for Claude Tag credential definitions**

*Goal:* catch, before a request is sent, the `allowed_hosts` and `path_prefixes` values that the Claude Tag API rejects. The API is in beta and limited to Claude Enterprise organizations.

**Rules that need only the definition itself**

- H1: Flag an IP address.
- H2: Flag a name without a dot, such as `intranet`.
- H3: Flag a host that includes a scheme or a port, such as `https://api.example.com` or `api.example.com:443`.
- H4: Flag a lone `*`.
- P1: Flag a path prefix that is just `/`.
- P2: Flag a path prefix whose first character isn't `/`.

**Rules that need outside knowledge**

- H5: Flag a `*.` entry spanning unrelated owners, with `*.com` and `*.github.io` as known cases.
- H6: Flag a host that no credential can reach, for example one of Anthropic's own.
- H7: Flag a host or wildcard that overlaps a block entry for port 443 in any of your Bundles. The API refuses it even when the overlap involves only some methods or paths.

**Rules that compare credentials in the same Bundle** (the API answers `409` on add or update)

- C1: The hosts and path prefixes equal those of another credential that isn't read-only. Ignore ordering when comparing.
- C2: A host is also covered by a read-only credential, meaning one that the API can read but not update or delete. Paths make no difference.

**Warnings for accepted values**

- W1: A prefix lacking a trailing slash matches by text, so `/v1/data` also admits `/v1/data-2`. Note that `/v1/data/` excludes `/v1/data` itself.
- W2: For any other overlap between credentials, report that the order of precedence decides which is sent, with no choice at the same level.
- W3: Remind the author to limit the secret at the service, since prefixes don't replace its permissions.